Twenty tools are listed on the Claude marketplace page for one website and web app building plugin, and a group of them relates to apps and deployment. Four end in `_app`: `create_app`, `duplicate_app`, `preview_app` and `publish_app`. The group also contains `connect_domain`, `get_deployment` and `get_logs`. The plugin that offers this set of tools to Claude is Macaly Cloud.